**The API shows our agent as `paused`, and we run self-hosted Claude Managed Agents on Kubernetes. That's enough to give the workspaces a fresh retention period, correct?**

The `paused` status doesn't settle it. The days counted for `dispatcher.retentionDays` restart from zero only if the dispatcher recorded the pause. The dispatcher checks every 5 minutes and records a pause only while that setting is above `0`. If it never recorded yours, idle time can keep counting through the pause, and a session past its limit can lose `/workspace` soon after you unpause.

When in doubt, reset the idle time yourself: as an administrator, send each idle or `paused` session an update session request with no changes, just before unpausing. On releases other than the latest, also check whether the setting can delete files during a pause.